# Stay put, go, or never return: the fate of blocks in a replayed Claude API history

Preserved thinking ties every `thinking` block from the Claude API to the conversation that came before it. On replay, a prefix check verifies that this earlier conversation is unchanged. For a developer assembling the next request, parts of the history fall into distinct groups.

Some items stay exactly where they are. A `role: "system"` message sent in the middle of the conversation, or a turn-scoped message that has been cleared, causes no failure when it keeps its position and its wording. A `fallback` block likewise remains at the spot where it appeared in its turn.

Some items are meant to go. In a turn holding a `fallback` block, the `thinking`, `redacted_thinking`, client-side `tool_use` and unpaired `server_tool_use` blocks ahead of the final `fallback` block are left out, starting with the first request that returns the turn. The full list is on the Refusals and fallback page under "Continuing the conversation", and following it is not a prefix break.

Some changes are out of the client's hands. Server-side compaction, context editing, thinking clearing and the API's own injected text alter what is processed on the server, yet the check examines the request in the form the client sent. None of them fails it.

Two client actions on thinking blocks do cause damage. Cutting one from the middle of the sequence invalidates all the blocks that follow. Returning one that was removed earlier invalidates whichever blocks were produced in its absence, so a thinking block that has left the history while new ones were generated should stay out.